**Beyond the overall validator run, I believe `/plugin-dev:create-plugin` only does extra checks for component types my plugin actually contains. Is that so?**

Yes. Phase 6 of this plugin-dev command for Claude Code makes each additional check conditional. If the plugin has skills, the skill-reviewer agent examines description quality, progressive disclosure and writing style. If it has agents, Claude verifies that their `<example>` blocks are clear and their triggering conditions specific, then runs validate-agent.sh on the agent files. For hooks, Claude runs validate-hook-schema.sh on `hooks/hooks.json`, tests the scripts with test-hook.sh, and verifies that `${CLAUDE_PLUGIN_ROOT}` is used.